Opus 5.6 is the account-type starting model in Claude Code for Pro, Max, Ultra, Team, and Anthropic API users. A session can open on Opus 5.5 instead in two cases. Having fast mode on can do it for new sessions on the Anthropic API, which includes subscription plans. An Enterprise organization that does not allow Opus 5.6 also does it, giving members Opus 5.5 or some other permitted model. Enterprise members whose organization allows Opus 5.6 get it. This selection is what the `default` alias resolves to.